The `--profile` flag of the `ant` CLI is an exception to the Anthropic SDK's credential precedence order. In that order, `ANTHROPIC_API_KEY` and `ANTHROPIC_AUTH_TOKEN` rank above profiles, which are named configuration files. With the latest version of `ant`, API requests that use a profile passed with `--profile` ignore both of those variables, and they ignore `ANTHROPIC_BASE_URL` as well.